# Comparison: Two Points Where cash-flow-snapshot Checks With the User

Anthropic's Small Business plugin, in the GitHub repository anthropics/knowledge-work-plugins, includes a skill called cash-flow-snapshot. The skill's gotchas.md file lists five known edge cases and connector failure modes: already-collected invoices in QuickBooks accounts receivable (AR) aging, varying PayPal settlement lag, inconsistent CSV column names, fixed costs hidden in one-off accounts payable (AP) entries, and a confidence band formula that breaks at zero mean payment lag. For two of the five, the remedy has Claude make an inference and then ask the user about it.

## CSV headers

Accounting exports name their columns differently, according to gotchas.md:

| QuickBooks CSV export | Wave |
|---|---|
| "Transaction Date" | "Date" |
| "Amount" | "Amount" |
| "Transaction Type" | "Account Type" |

Rigid parsing that demands exact names like "Date", "Amount", "Type" fails silently.

## The two checks side by side

| | CSV column mapping | Recurring fixed costs |
|---|---|---|
| **Inference** | Fuzzy-match the headers | Treat repeating AP entries as recurring fixed costs in the forecast |
| **Rule** | date → transaction date → txn date; amount → debit/credit; type → category → account type | Same vendor, similar amount (±10%), 3+ consecutive months |
| **Shown to the user** | The header row | The list of entries treated as fixed |
| **Question** | Confirm the mapping before computing | "I'm treating these as fixed monthly costs — does that look right?" |

For the header check, gotchas.md states its reasoning directly: "one question beats a silent wrong forecast."